`wg-support-needed` is the label on a Model Context Protocol (MCP) Specification Enhancement Proposal (SEP) that neither a working group nor the Core Maintainers have agreed to sponsor yet. Such a proposal stays a draft pull request for developing the idea in the open. It is not yet in the SEP process, and its `Status` header stays unset. After 180 days without a sponsor it becomes `dormant`. Finding a sponsor and reopening the PR returns it to `draft`.